About 35% is the drop in median time to first token, the wait for a response to begin, that Anthropic reported for Claude Code requests with 500K to 1M tokens. The number appeared in the company's November 2, 2026 changelog. Anthropic tied the improvement to message threads, a public beta feature in which each request after the first sends just the new messages and the ID of the previous response.